New accounts, overlapping accounts and leads, overlapping partners, partner recommendations and partner shared contacts each have a tool named after them in one Claude marketplace plugin. Those tools are `find_new_accounts`, `find_overlapping_accounts_and_leads`, `find_overlapping_partners`, `find_partner_recommendations` and `find_partner_shared_contacts`. Together they are the five "find" tools among the 16 that the Crossbeam plugin for Claude lists.